`inferenceGatewayBaseUrl` (Gateway base URL) is a string key in Claude Desktop on 3P, present since version 1.2581.0, that holds the full URL of the inference gateway endpoint. It is labeled consent required. A value that a bootstrap server delivers applies only after the user approves it, unless machine-scoped device management set that server's address. The `trustBootstrapDelivery` key overrides that default. A value set in an MDM profile, the local configuration file or the Enterprise Admin Console needs no approval.